**Q: Gateway takes Anthropic Messages requests from Claude Code and forwards them to Bedrock via Converse. Does auto mode's server-side check still work?**

No. The server-side classifier review that Claude Code's auto mode uses isn't supported through Amazon Bedrock's Converse API. When your gateway accepts the Anthropic Messages format and forwards to Bedrock, it has two destinations that preserve the review: Bedrock's InvokeModel API and Bedrock's Mantle endpoint. Switch the gateway's upstream calls to one of those. If you choose InvokeModel, the gateway must also ask for the review by moving the `anthropic-beta` header values that Bedrock accepts, including the review's value, into the `anthropic_beta` body field as an array, and by keeping the `safeguards` body field.